**Curious about the storage side: once my agent finishes its task, what becomes of the conversation record in Claude Managed Agents?**

It stays. Claude Managed Agents (beta) treats each session as a stateful resource, and the session's transcript persists until you delete it yourself.

Relatedly, Managed Agents is not eligible for zero data retention, usually shortened to ZDR. There is exactly one carve-out: self-hosted Managed Agents under Legacy ZDR. Self-hosted means the sandboxes run on your own infrastructure, as opposed to a `type: cloud` environment. If your sessions use cloud environments, the exception does not apply to them, so they fall outside ZDR and their transcripts remain until you remove them.